Forty sample customer messages are all that a bike-rental support agent has for testing, and its developer plans to hand every one of them to Claude Code for automated cost tuning. That would leave nothing to check the results against. A search with the Claude API skill's `hillclimb` command needs a held-out split, a group of tasks that the search never reads:

```text
/claude-api hillclimb
```

The search decides on that split whether to adopt each change. A change tailored to the tasks the search has seen can look good on them and fail elsewhere, and this confirmation step exposes it. In Anthropic's tau2-bench retail search on earlier models, it caught the prompt edits, which brought no durable gain. The developer therefore sets some of the messages aside before starting the command in the evaluation's directory.